`ListAgents` is a Claude Code tool that lists the agents and sessions Claude can message with `SendMessage`, the tool that sends those messages. It also backs the `/list-agents` command. `ListAgents` isn't present everywhere: it appears only in sessions where cross-session messaging is enabled.